Reviewing a design for her company's inventory tool, an architect named Fatima read a suggestion that the client, rather than the MCP (Model Context Protocol) server, should run the server's tools while answering the server's model requests. She asked whether that widened what the server could reach, and whether the server's stored state would be lost.

SEP-1577, Sampling With Tools, created 2025-09-30, addressed both points for this follow-up idea, which it left out of scope. It called the arrangement safe because the client would be restricted to the requesting server's own tools during sampling. It also observed that if the mcp-session-id were propagated, any server-side session context and caching could still be used. Fatima can cite that reasoning, while noting that the session benefit depends on passing the ID along and that SEP-1577 did not add the feature.